**Q: My Claude Managed Agents reconnect code reads history, then tails the stream with `if (seenEventIds.has(event.id)) continue`. Sometimes it hangs forever even though the session finished. Why?**

That `continue` jumps over your exit checks. If the terminal event (the one signalling you can stop reading) was already in the history response, its ID is in the set, so the loop skips it and never exits. Let deduplication guard only your `handle(event)` call, and run the terminal checks on seen events too (TypeScript SDK):

```ts
for await (const event of stream) {
  if (!('id' in event)) continue
  if (!seenEventIds.has(event.id)) {
    seenEventIds.add(event.id)
    handle(event)
  }
  if (event.type === 'session.status_terminated') break
  if (event.type === 'session.status_idle' && event.stop_reason.type !== 'requires_action') break
}
```